**Decision guide: where to find usage and spend in Claude for Government**

On Dec 17, 2026, the Claude changelog from Anthropic reported that Organization Owners in Claude for Government could now see usage and estimated spend and could retrieve those same figures with the Analytics API. Both capabilities launched in beta. The right route depends on your role and on where the numbers need to go.

**Are you an Organization Owner who wants to look at the figures in the product?**
Open the Breakdown tab, the beta view of usage and estimated spend. Expect one gap there: for Anthropic-managed seats, the tab reports usage and leaves out spend.

**Do the figures need to flow into tools your organization already runs?**
Use the Analytics API. An admin enables it under Settings > Config, and it serves to bring usage and cost into your own tools. It is a beta feature.

**Are you a tenant admin who needs to see more than one organization?**
Go to the tenant admin portal and open its Analytics page, which displays usage and estimated spend across your organizations. This option is in beta and exists for tenant admins at eligible customers.

**Is a seat in the Breakdown tab showing activity without a spend figure?**
Check whether Anthropic manages that seat. Usage with no spend is how Anthropic-managed seats appear in the tab.

Whichever view you choose, the spend shown in the Breakdown tab and on the Analytics page is estimated spend.